Before each test run, a developer of a chess-commentary app clears his credential environment variables, runs one command under different settings, and exports the variables again. He forgets the last step about once a week.

The `ant` CLI for Claude Platform offers a global `--profile` flag that selects a named profile for a single command. With the latest version of `ant`, that profile takes precedence over both `ANTHROPIC_API_KEY` and `ANTHROPIC_AUTH_TOKEN`, so the variables can stay set. If he has a profile named `staging`, the command is:

```bash
ant models list --profile staging
```

The precedence rule is tied to the latest version of `ant`, so he should update an older install before he stops clearing the variables.